Hana, an operations engineer, has two identifiers pasted in her notes: `apc_01SvpyRQK3nN6eH9uhRA7n1q` and `capp_011CZkZjLP1cWxj5EtMmdgbq`. She wants to see which credentials are stored in her team's Claude Tag Bundle and cannot remember which value belongs in the URL.

The prefix settles it. List Bundle Credentials, a beta Claude Tag organization endpoint in the Claude API, takes one path parameter, `bundle_id`. It is a string holding the Bundle's identifier, and that identifier starts with `capp_`. The `apc_` value has the form of a credential's own `id` in the endpoint's example response, so it is not the one to use. Hana's request path becomes:

```
GET /v1/organizations/claude_tag/bundles/capp_011CZkZjLP1cWxj5EtMmdgbq/credentials
```

If she wraps the call in a script, she can check that the input begins with `capp_` before sending it.